The four `onQueryState…` callbacks of `IMeetingAICompanionQueryHelperEvent` report the state of AI Query, the meeting Q&A feature of Zoom AI Companion, in the Zoom Meeting SDK for Windows. `onQueryStateNotSupported()` means the meeting doesn't support AI query and takes no argument. The other three each pass a handler pointer, and `onQueryStateStarted` signals that query is active and questions can be sent. The Zoom plugin's Windows example in anthropics/knowledge-work-plugins overrides them with these signatures:

```cpp
void onQueryStateNotSupported() override;
void onQueryStateSupportedButDisabled(IMeetingEnableQueryHandler* pHandler) override;
void onQueryStateEnabledButNotStarted(IMeetingStartQueryHandler* pHandler) override;
void onQueryStateStarted(IMeetingSendQueryHandler* pHandler) override;
```